Data access, API calls and external actions share a requirement, which is that Claude be given access to something. Anthropic calls this tool connectivity and identifies it with Model Context Protocol (MCP). Workflows, standards and methodology share a different requirement, namely that Claude be taught how to do something. That is procedural knowledge, and in the quick reference table of Anthropic's December 2025 article on skills and MCP servers, it is what a skill is.